**User limit versus group limit: the stricter one wins, right? And is there a cap if I set nothing?**

Not quite. In Claude Enterprise, an individual limit always overrides a group limit, whether it is higher or lower. A member with a generous personal limit in a tightly capped group follows the personal limit, and the reverse holds as well.

An org-wide limit sits above both and remains the hard ceiling.

On your second question, no limit anywhere means no limit. When a member has no individual limit and none of their groups has one, their spend isn't capped. Assigning group spend limits is the scalable way to avoid that, since every member inherits the group's per-user monthly limit.